**Q: I'm new to security research and a bit nervous about this. I've been reading through the Claude for Teachers skills code, and my impression is that Anthropic actually welcomes outside people reporting flaws there. Have I got that right?**

Yes. In the security policy of anthropics/k12-teacher-skills, the GitHub repository for the agent skills included with Claude for Teachers, Anthropic says it appreciates "the work of security researchers acting in good faith in identifying and reporting potential vulnerabilities." The appreciation is stated for researchers who act in good faith. The same policy calls the security of Anthropic's systems and user data Anthropic's top priority, and it asks that validated vulnerabilities be reported through Anthropic's HackerOne submission form.